**How to cache a tool-using coding agent with the Python SDK**

An agent that calls tools and edits code step by step usually makes a new Claude API call for each step, which makes it a good fit for prompt caching, the reuse of a prompt prefix across requests. Keeping relevant code sections or a summarized code base in the prompt also improves code base Q&A and auto-complete.

**1. Turn on automatic caching.** For a multi-turn exchange, one top-level field is enough, and the system handles breakpoints, the points where the prefix is cached:

```python
client = anthropic.Anthropic()

response = client.messages.create(
    model="claude-opus-5-6",
    max_tokens=1024,
    cache_control={"type": "ephemeral"},
    system="You are a coding assistant. A summary of the code base follows. ...",
    messages=[{"role": "user", "content": "Where is the retry logic defined?"}],
)
print(response.usage.model_dump_json())
```

Switch to explicit block-level breakpoints when sections of the prompt change at different frequencies.

**2. Keep tool history stable.** The keys in `tool_use` content blocks need a fixed order. If a component written in Go or Swift converts the history to JSON, check it, because such languages can randomize key order and break the cache.

**3. Watch where writes land.** The cache is written only at a breakpoint. If that block varies per request, the prefix hash never matches, and the lookback for earlier matches finds only entries previously written at breakpoints.

**4. Read the usage.** `cache_creation` reports `ephemeral_5m_input_tokens` and `ephemeral_1h_input_tokens`, which sum to `cache_creation_input_tokens`. An agent using web search or another server tool may see 5-minute writes it never requested, because those results are cached automatically.